**How far and which way a computer scroll goes**

Every scroll in the computer toolset of the Claude beta Messages API has to say how far to move and in which direction. Distance is counted in "clicks" of the scroll wheel, and direction is one of `"up"`, `"down"`, `"left"` or `"right"`. Four clicks to the left would be written as:

```json
{"scroll_amount": 4, "scroll_direction": "left"}
```

The count goes in `scroll_amount` and the direction in `scroll_direction`, whose type is `BetaComputerScrollDirection`. These are the two required fields of `BetaComputerScrollInput`.